# Design note: showing web activity in a research agent

**Context.** Our research agent is built on the TypeScript Agent SDK, and its interface lists what Claude searched for and fetched. This note records how we treat the results of the two web tools.

**`WebSearch`.** The tool returns a `WebSearchOutput` containing `query`, `results`, `durationSeconds` and, optionally, `searchCount`. The `results` array mixes two kinds of entry. Some are plain strings, which we show as text. Others are objects holding a `tool_use_id` and a `content` array of `{ title, url }` pairs, which we show as links.

**`WebFetch`.** The tool returns the fetched content together with HTTP status and metadata:

```typescript
type WebFetchOutput = {
  bytes: number;
  code: number;
  codeText: string;
  result: string;
  durationMs: number;
  url: string;
  artifactRead?: {
    slug: string;
    ver?: string;
    seeded?: false;
  };
};
```

The row header uses `url`, `code`, `codeText`, `bytes` and `durationMs`, and the body shows `result`. The two tools report time in different units, seconds for search and milliseconds for fetch, so we convert before display.

**Decision: no logic on `artifactRead`.** This object is Claude Code's own bookkeeping. It appears only when Claude fetched an artifact that the session can publish to, and Claude Code reads it back when a session resumes so that a later publish builds on the right version. Application code has nothing to do with it, so ours ignores it.

For anyone who meets it while debugging: `slug` names the artifact, and `ver` is the version that the read put on record, omitted when none was recorded. `seeded: false` flags a read whose full source didn't reach Claude, and that field requires Agent SDK v0.3.239 or later.